A museum is building a visitor guide on Google Cloud. The developer's wish list includes reusing a long exhibit catalog across questions, pointing answers back to passages, returning data in a fixed format and calling the ticketing system. She is about to build several of these herself.

Claude Models on Google Cloud (Google managed), operated by Google as part of Agent Platform, supports features that match the list. Its supported features include:

- Messages API
- Prompt caching
- Thinking
- Tool use
- Citations
- Structured outputs
- Resumable Messages, in beta
- Fast mode, on supported models

Her four wishes map to prompt caching, citations, structured outputs and tool use. Two entries carry conditions: Resumable Messages is a beta feature, and fast mode applies only to the models that support it. For anything not on this list, Anthropic's Features overview names every feature, and each feature's page shows whether the Google managed offering supports it.